**Remote Control in Claude Code 2.1.326**

Remote Control, the Claude Code feature through which a session's replies reach a phone or browser, began streaming those replies as they are written in version 2.1.326. Streaming applies to replies from `claude remote-control`, from Claude Desktop sessions and from VS Code sessions. The release also improved how secrets are masked in push notifications, both those from Remote Control and those from cloud sessions.